An engineer at a real-estate listings company holds one Claude key that covers the whole organization. He wants a test message to run in the listings team's area, and he can't see how to say where the command belongs.

With a personal or service account key scoped to the organization, the `ant` CLI needs you to specify the workspace in which the command runs. There are two routes. Setting `ANTHROPIC_WORKSPACE_ID` works without further setup, since the CLI reads that environment variable automatically. The `--workspace-id` flag puts the choice on the command itself:

```bash
ant messages create \
  --workspace-id wrkspc_01... \
  --model claude-opus-5-6 \
  --max-tokens 1024 \
  --message '{role: user, content: "Hello, Claude"}'
```

Either way, the value must be an ID of the form `wrkspc_...`. A display name such as "Listings" doesn't meet that requirement.